**Analytics dashboard, server-managed settings, and SSO by plan**

The Claude Code analytics dashboard with its contribution metrics, server-managed settings, and SSO share one pattern among Claude subscription plans. All are available on Team and Enterprise, and none is available on Pro, Max, or Ultra. This comparison covers sign-ins with a claude.ai account, not cloud providers or Anthropic Console API keys. Where an Enterprise organization has the HIPAA configuration applied, some plan features are turned off.